**Q: We like our business-facing contract summaries very narrow. With the stakeholder-summary skill from claude-for-legal, my understanding is that the escalation routing check can move out of the main text as long as it's still somewhere. Have I got that right?**

A: Yes. The skill, part of the commercial-legal plugin, allows the escalation reconciliation to live in a "routing status" footer or in an attached note when the stakeholder-facing summary needs to stay narrow. The reconciliation is the tally of which approvers named in the contract review have been routed and which have not. Moving it is permitted, and deleting it is not: whenever the review named approvers, it has to exist. The skill gives its reason in one sentence: "A summary that implies routing is complete when it is not is worse than no summary."